**`eager_input_streaming` checklist: four required safeguards**

`eager_input_streaming` streams a Claude API tool's input without server-side buffering or validation. Any client that enables it always needs these protections:

1. Check the parsed input against the tool's schema before the tool runs.
2. Execute tools only when `stop_reason == "tool_use"`.
3. Guard the exceptions that the SDKs raise for JSON they cannot parse at all.
4. On failure, answer with an error `tool_result` if the `tool_use` block is in hand, and otherwise re-issue the request.